The Claude Cookbooks issue guidelines recommend two places for showing off a project built with Claude. One is the #share-your-project channel on Anthropic's Discord, reached at anthropic.com/discord. The other is the r/ClaudeAI community on Reddit. The guidelines call these the best places to showcase work and say they are good for getting feedback and connecting with other developers.